# Field notes: two request-body settings for a tutoring chat on the Messages API

A tutoring app holds long conversations, uses extended thinking, and never shows the thinking text to students. Two additions to Claude API requests from early 2026 fit that profile.

**`cache_control` in the request body.** The app's original code placed cache breakpoints, the markers for where caching applies, on individual blocks and moved them by hand after each turn. Automatic caching, launched for the Messages API on February 19, 2026, removed that chore. With a single `cache_control` field added to the request body, the system cached the last cacheable block and advanced the cache point as the lesson got longer.

Adopting it did not force a rewrite. Automatic caching worked alongside block-level cache control, so the app could keep block-level settings wherever it wanted fine-grained optimization. The launch platforms were the Claude API and Microsoft Foundry.

**`thinking.display`.** The `display` field for extended thinking launched on March 16, 2026. This fragment shows only that field, not a complete thinking configuration:

```json
{
  "thinking": {
    "display": "omitted"
  }
}
```

With `"omitted"`, the response still contained thinking blocks. Their `thinking` field was empty, and their `signature` was preserved for multi-turn continuity, which matters in a conversation that runs for many turns. The gain was faster streaming.

**A budgeting caution.** An empty `thinking` field can look like a discount, but billing was unchanged by this setting. The app's cost forecast should stay the same when `display` is switched to `"omitted"`.